**The `docx` example description in skill-creator**

The `docx` skill description is the sample that Anthropic's skill-creator skill (financial-services repository) gives for the `description` field of SKILL.md frontmatter. It says what the skill does, then lists numbered triggers: "Comprehensive document creation, editing, and analysis with support for tracked changes, comments, formatting preservation, and text extraction. Use when Claude needs to work with professional documents (.docx files) for: (1) Creating new documents, (2) Modifying or editing content, (3) Working with tracked changes, (4) Adding comments, or any other document tasks"